**An Anthropic API key is the wrong start for Bedrock**

Amara, a cloud administrator, was told that her team will reach Claude through its AWS environment. She followed a tutorial that had her create an Anthropic account and an API key, and none of it matched the AWS setup that the developers expected.

She had followed the steps for a different access path. Anthropic's direct API uses an Anthropic account and API key. Using Claude through the Bedrock API requires configuring the AWS CLI (the AWS command-line tool) and installing a Bedrock SDK, according to the evaluation in the Claude Cookbook's Retrieval Augmented Generation guide (July 2, 2024). The two paths have fundamentally different authentication and setup processes.

Amara's task list is therefore to configure the AWS CLI and install a Bedrock SDK. In that guide's recorded run, an answer that gave direct API steps for a Bedrock question was marked incorrect.